An administrator who wants to hold Claude API costs below what the usage tier allows needs to do two things: check the organization's monthly spend cap, the most it can spend on the API in a calendar month, and enter a limit of the organization's own. Both are done in the Claude Console under Spend limits, whose address is `platform.claude.com/spending/spend-limits`.